Directory handling in the Claude API memory tool depends on which command receives the directory path. The tool is client-side, so your application implements each case:

- `delete` removes the directory together with all of its contents, recursively.
- `rename` gives the directory its new name.
- `str_replace`, which swaps text in a file, returns a "file does not exist" error.
- `insert`, which adds text at a line, returns a "file does not exist" error as well.

The root directory `/memories` is an exception to the first two cases, since deleting or renaming it should be rejected.